Before any code is written for a Zoom Meeting SDK integration in Unreal Engine, the version alignment of the SDK's Unreal wrapper should be validated. This check comes first in a list of three practical steps. The recommendation belongs to the Meeting SDK Unreal Guide, a file in the partner-built Zoom plugin within Anthropic's `knowledge-work-plugins` repository on GitHub.